**Fragua Data Spain: A Claude Plugin for Spanish Property Data**

Fragua Data Spain is a plugin listed in the Claude marketplace. Its purpose is to bring Spanish real estate insights from Fragua by Atlas Real Estate Analytics into Claude. The listing offers an "Add to Claude" button and shows three components under the heading of what is included.

The first component is a connector that shares the plugin's name, Fragua Data Spain. It connects to the host `apiv2.atlas-reanalytics.com`.

The other two components are skills, each of which supplies guidance for working with the data. One is called `get-started`, and it explains how to ask Fragua Data Spain for three kinds of information about Spain: real estate market data, listings and demographics. The other is called `fragua-data-spain-governance`, and it guides Spanish real-estate analyses that draw on Fragua Data Spain. The areas it covers include valuations, comparables, cadastre, market metrics, demographics, demand, land developments, senior living, flex living and PBSA.

The parts therefore divide their work. The connector provides the link to `apiv2.atlas-reanalytics.com`, the `get-started` skill addresses how to phrase requests for data, and the `fragua-data-spain-governance` skill guides analyses across its range of topics. Demographics appears in the descriptions of both skills.